**If I leave out `thinking`, Claude Opus 5 won't think, right?**

*That's how my Opus 4.8 integration behaved: no `thinking` field in the Claude API request, no extended thinking. I assumed Opus 5 works the same way.*

That default has flipped. On Opus 4.8 and Opus 4.7, omitting `thinking` did mean no thinking. Claude Opus 5 has thinking on by default, so a request without the field runs adaptive thinking, exactly as if you had sent `thinking: { type: "adaptive" }`. TypeScript code carried over from Opus 4.8 or 4.7 that relied on the missing field will therefore get thinking on Opus 5. To switch it off there, send `thinking: { type: "disabled" }` explicitly, which Opus 5 accepts only at effort `high` or lower.